**So I'm watching a subagent in Claude Code grind through some long command, and I really want it to see my message now, not later. Is there a key for that, and what happens to the command?**

Use the send-now key, ctrl+enter. Since Claude Code 2.1.286, pressing it in a subagent's view moves the subagent's running command to the background, so your message is read right away. The release made a second change to the same key for skills. When a skill's own shell command is running, ctrl+enter now moves that command to the background instead of ending it. In both cases, the running command goes to the background when you send.